# Cross-site product comparison with Claude in Chrome

Comparing laptops, TVs or vacuums online usually means holding several browser tabs in mind at once. Each retailer lays out its specifications differently, and the shopper flips back and forth trying to remember which model had the longer battery life. Claude in Chrome, a browser extension offered to subscribers on any paid Claude plan, takes over this chore once the extension is installed. It reads the product pages that are open, extracts their specifications, lines them up in consistent columns and writes the result as a comparison table in a Google Doc.

## Normalization

The step that makes the table useful is normalization, which means turning differently worded data into one shared format. It covers three kinds of mismatch:

- **Labels.** One site writes "Memory" where another writes "RAM". Claude files both under the same heading.
- **Claims.** A battery rated "up to 15 hours" on one page and "12 hrs mixed use" on another is converted into comparable estimates.
- **Placement.** Specifications tucked inside a collapsible section, such as a "Tech Specs" accordion, are still pulled out.

## The tab group

Claude in Chrome has a designated tab group, and a banner highlights the group of tabs in which Claude is active. Product pages that were opened earlier can be dragged into that group. Claude can read and work across every tab in the group simultaneously, so the shopper never needs to bring each page to the front in turn.